Beta headers are Claude Platform's way of opening experimental features and new model capabilities before those join the standard API. Task budgets are an example: with `task-budgets-2026-03-13`, a Messages API request to a supported model can set an advisory token total for an agentic loop. The Python SDK passes the header through `betas`:

```python
import anthropic

client = anthropic.Anthropic()

with client.beta.messages.stream(
    model="claude-haiku-5-5",
    max_tokens=128000,
    output_config={"task_budget": {"type": "tokens", "total": 30000}},
    messages=[{"role": "user", "content": "Triage the open bug reports."}],
    betas=["task-budgets-2026-03-13"],
) as stream:
    response = stream.get_final_message()
```